**Q: Filling in a vendor comparison spreadsheet. Just need counts: how many Claude models per platform support per-message effort?**

Per-message effort is the Messages API beta that changes the effort level partway through a conversation using a system message. The counts run from ten down to three:

| Platform | Models |
| --- | --- |
| Claude API | 10 |
| Claude Models on Google Cloud (Anthropic managed or Google managed) | 10 |
| Microsoft Foundry (hosted on Anthropic) | 10 |
| Claude Platform on AWS | 8 |
| Amazon Bedrock (`bedrock-runtime`) | 6 |
| Microsoft Foundry (hosted on Azure) | 5 |
| Amazon Bedrock | 3 |

A longer list doesn't always contain a shorter one. Claude Mythos 5.1 is among Amazon Bedrock's three, yet it is missing from the eight on Claude Platform on AWS.